While tidying up what a newsroom's agent had saved, Yusuf came across a listing entry that showed a folder-like path and a type but no identifier. He wondered whether it was a damaged document that he should remove.

It was a `memory_prefix` item (`BetaManagedAgentsMemoryPrefix`). List Memories, the beta Claude API endpoint that lists the text documents (memories) in a memory store, returns this directory marker in place of the memories that lie below the requested `depth`:

```json
{ "type": "memory_prefix", "path": "/projects/foo/" }
```

The marker stands for one or more memories whose paths start with its `path`. It isn't a stored object and has no ID, so Yusuf has nothing to repair. It does count toward the page `limit`, which means a page of 20 items can contain fewer than 20 memories.